# Design note: how host state reacts to TypeScript Agent SDK messages

A host application on the TypeScript Agent SDK keeps local state: a command list, a transcript with a title, and a record of file checkpoints. Each has a message that tells the host what to do with it.

## Command list: replace

`SDKCommandsChangedMessage` is a `"system"` message with the subtype `"commands_changed"`. It arrives when the available commands differ from before, for instance after the agent enters a subdirectory and Claude Code discovers skills. Because its `commands` array of `SlashCommand` items is the whole new list, the host swaps out its cached copy and performs no merge.

## Transcript and title: reset

`SDKConversationResetMessage` uses its own top-level type, `"conversation_reset"`. The session continues, but its conversation has been replaced. The host starts an empty transcript keyed by `new_conversation_id` and forgets the cached session title. In a `query()` call, only `/clear` and its aliases cause this message.

The reset is unconditional. The optional `trigger` field, available from Claude Code v2.1.281, can be `"clear"`, `"plan_mode_exit"`, `"fresh_session"`, or `"onboarding"` and explains what discarded the conversation. The host does not gate on it: a message with no `trigger`, or with a value the host has never seen, still clears the transcript.

## File checkpoints: record both outcomes

`SDKFilesPersistedEvent`, a `"system"` message with the subtype `"files_persisted"`, is emitted when file checkpoints are persisted to disk. It reports two arrays:

```typescript
files: { filename: string; file_id: string }[];
failed: { filename: string; error: string }[];
processed_at: string;
```

The host reads `filename` and `file_id` from each entry of `files`, reads `filename` and `error` from each entry of `failed`, and stores the `processed_at` string with them.